**I assumed the browser caches under `Microsoft\Windows` are merely skipped by srt's profile grant, like the temp folder. Correct?**

Not quite. Anthropic Sandbox Runtime (srt), in its Windows (alpha) profile read grant, protects those caches with an explicit deny, because they contain cookie and history databases and pages fetched with your sign-ins. `Windows\INetCookies`, `Windows\INetCache` and `Windows\WebCache` under `%LOCALAPPDATA%\Microsoft` are protected, along with `IdentityCache`, `TokenBroker` and `OneAuth` in the same place. `Credentials`, `Protect`, `Vault`, `Crypto` and `SystemCertificates` are protected under both `%APPDATA%\Microsoft` and `%LOCALAPPDATA%\Microsoft`. The registry hives are on the list too: `NTUSER.DAT*`, `ntuser.ini`, `ntuser.pol` and `%LOCALAPPDATA%\Microsoft\Windows\UsrClass.dat*`.